**What chart should I bring to the go-live meeting after a Claude API cost project?**

Bring a plot with one point per candidate configuration, showing eval score against cost per task, and mark the Pareto frontier on it. The frontier is the set of configurations that no other candidate beats on one measure without losing on the other. The production cutover decision is read from that frontier.

Use cost per task instead of price per token, because a cheaper model that fails still bills its tokens and then the retry. The points need enough data behind them: the bar for cutover is around fifty cases and at least five trials per configuration. Shadow-run the winner on live traffic before switching, with its own approval, since that roughly doubles production spend while it runs.